Knowing whether a Claude Managed Agents session actually started matters to `shrink`, which works from what sessions were seen to use. The dispatch record is a weak signal for this, since it is written ahead of sandbox creation: a failed `sandbox create` leaves a session with no records and makes `shrink` refuse for the entire window. ARCHITECTURE.md in Anthropic's openshell-policy quickstart points to an entry written only after a create as the more reliable evidence, the `reverify` entry.